**Q: What's in `thread.params` on the Claude SDK's message thread helper, and what would I use it for?**

It holds the helper's fields plus the full conversation. Message threads are a Claude API beta (`message-threads-2026-08-12`) that stores a conversation on the server, and the params are how you carry one over into a fresh thread. Pass them to the method that creates a helper, for example after setting a different `system` prompt.

The accessor is `thread.params`, written `thread.Params` in C# and Go, `thread.params()` in Java and `$thread->params()` in PHP.

Request options are the catch. Only in Ruby do the params include them. In the other SDKs the params leave the request options out, so supply them again when you create the new helper.